**Tool runner on Claude Platform on AWS: Messages only, or agents too?**

Both. On Claude Platform on AWS, the SDK tool runner (Anthropic's helper for executing your tools automatically when Claude requests them) works with the Messages API and with Managed Agents. Each combination is in beta and covers all models. The first-party Claude API has exactly the same support: Messages API in beta, Managed Agents in beta, all models.

Managed Agents uses a variant called the session tool runner, found in the Python, TypeScript and Go SDKs. Take care not to confuse Claude Platform on AWS with Amazon Bedrock, because Bedrock is listed with Messages API support only.